**Block automatic updates** is a Claude for Government setting that release 2026.11.24.1 extended, as a breaking change, to cover the Claude Code command-line tool. The extension applied to organizations whose **Config** page has a **Claude Code** section. Where the setting is on in those organizations, these two commands install nothing:

```
claude update
claude install
```

New versions of Claude Code should be distributed with a package manager there.